**Am I right that I can ask Claude for release notes based on what my team finished in Shortcut?**

Yes. Drafting release notes from everything your team finished this week is one of the example requests on the Shortcut plugin's listing in the Claude marketplace. The listing suggests four others as well. You can ask what's left in your current sprint, have Claude find the open bugs assigned to you, get a summary of the discussion on a story, or hand over a bug report so that Claude files a story from it and adds that story to this sprint.